On the whiteboard of a team building an accessibility-audit agent for online shops is a list of open questions: when the agent should ask permission, how often it should report progress, how it should delegate to helper agents, and what to do with scaffolding written for their previous model. The agent now runs on Claude Fable 5.2.

Every item maps to a topic on the Claude Platform page "Prompting Claude Fable 5.2", which applies to Claude Mythos 5.2 as well:

```
https://platform.claude.com/docs/en/build-with-claude/prompt-engineering/prompting-claude-fable-5-2.md
```

The page covers approvals, progress updates, subagents, and instructions and harnesses written for earlier models, which match the four whiteboard questions. Its other topics are effort, early stopping, code ownership, built-up caution, and reports and refusals. The team can read the advice for each question there before rewriting the agent's prompt.